To keep her table tidy, Mei plans to split each saved session overview into columns, drop the fields she doesn't recognize, and timestamp rows with whichever worker's clock is handy.

Both ideas break the rules for a `SessionSummaryEntry`, the record that a Claude Agent SDK `SessionStore` returns from `listSessionSummaries`. In Python it has three fields:

```python
class SessionSummaryEntry(TypedDict):
    session_id: str
    mtime: int
    data: dict[str, Any]
```

TypeScript names the first field `sessionId`. The `data` field is opaque state owned by the SDK, so Mei must persist it verbatim without interpreting it. The `mtime` field is the storage write time of the sidecar, the stored summary that accompanies the transcript. It must share a clock source with the `mtime` values that her store's `listSessions` method (`list_sessions` in Python) returns.